"A customer says her receipt never came. Can we see what we sent?" The question lands with Daniel, a support agent at a ticketing company that sends its mail through Mailtrap. His manager also wants overall numbers on the company's sending.

Both requests are covered by the Mailtrap MCP (Model Context Protocol) server, available as a plugin in the Claude marketplace. It includes three tools for sending statistics and email logs:

```
get-sending-stats
list-email-logs
get-email-log-message
```

Daniel's question is about one message, so the log tools apply: `list-email-logs` lists the email logs, and `get-email-log-message` fetches an individual message from them. His manager's question is about sending as a whole, which is the job of `get-sending-stats`, the Mailtrap server's tool for sending statistics.